**Q: Eval's passing and checked in. Can something hunt for Claude API savings beyond the ideas we already listed?**

Yes. With an eval in place, a Claude API project has two routes. The first is the validation step inside `/claude-api cost-optimize`. It takes the levers (cost-cutting changes) already on your ranked shortlist and measures them against the eval, one change at a time, keeping or reverting each.

The second is `/claude-api hillclimb` with the goal "Cut cost per request". That command runs its own search for improvements instead of working from your list, so it fits what you are asking for. Choose the validation step when the question is whether your shortlisted levers deliver, and hillclimb when you want an independent search. Both routes assume the eval already exists.